The Claude Team plan at nonprofit pricing has a minimum of 2 seats, which means organizations with fewer than five employees can use it too. Individual users have another option, Claude Pro, at $20/month. The AI fluency for nonprofits course and the use case library are suggested starting points for small organizations.